**If the customer just goes quiet, I figure the skill eventually closes the inquiry out for us. True?**

It does not. When no answer arrives within the configured interval, the Claude for Manufacturing `customer-inquiry-intake` skill surfaces the inquiry as stale, showing its provisional bid/no-bid recommendation and the questions still open. The skill's rule is that "stale is a visibility change, never a status change", so customer silence never leads it to cancel, decline, close or no-bid anything. The inquiry stays open, and the estimator makes the call: quote it with exclusions or drop it deliberately. Both count as decisions, whereas aging out silently does not, and the skill's reference calls that the single most common way a request for quote (RFQ) joins the unbid book of jobs never quoted.